**Detecting when alpha channel mode turns on or off in Zoom**

An app that uses the background-removal mask of alpha channel mode can listen for the mode being switched on or off. The Zoom plugin's guide to raw capture with the Zoom Windows Meeting SDK (anthropics/knowledge-work-plugins) handles this with an event listener class. That class implements `IMeetingVideoCtrlEvent`, along with the interface's other methods, and reads the new state from the `isAlphaModeOn` parameter of the overridden `onVideoAlphaChannelStatusChanged`.

```cpp
void onVideoAlphaChannelStatusChanged(bool isAlphaModeOn) override {
    std::cout << "[ALPHA] Alpha channel mode: " 
              << (isAlphaModeOn ? "ON" : "OFF") << std::endl;
}
```